**Q: My hunch is that running crm-autopilot's sweep every day would be overkill for a small shop. Fair?**

Fair, and the skill agrees. The crm-autopilot skill in Anthropic's small-business plugin says daily standing runs (its scheduled CRM sweeps) are usually too often, because there isn't enough new activity and the report becomes noise the owner stops opening. Weekly or twice a week fits most businesses, matched to how often the owner actually talks to customers. Claude is told to ask once at setup and then leave the cadence alone:

```
Weekly on Monday, or twice a week? Weekly works for most people — daily
ends up being a lot of empty reports.
```